A school librarian wants a regular update on children's publishing news but isn't sure how to phrase the instructions or how often to ask for it. He would like to be walked through the decisions.

The "Create with Claude" route for scheduled tasks in Claude Cowork, available on paid plans, suits him. He clicks "Scheduled" in the left sidebar to reach the **Scheduled tasks** page, clicks "New task" in the upper right, and chooses "Create with Claude." A new task opens, auto-filled with a prompt asking Claude to create a scheduled task.

Claude may ask multiple choice questions first. Once it has what it needs, it outputs the task's name, its schedule, and what the task does. When prompted, the librarian clicks "Schedule" to confirm, and the task is added to the **Scheduled tasks** page.